**Design note: the Claude judge in the Claude Cookbook RAG evaluation**

End-to-end accuracy in the Claude Cookbook guide "Retrieval augmented generation" (July 2, 2024, written in Python) is decided by a Claude model acting as judge. In the recorded run the judge was Claude 3.5 Sonnet, and Claude 3 Haiku generated the answers. The judge compares the pipeline's Generated Answer with a reference called the Correct Answer.

*Output format.* The reply is XML, with the reasoning placed ahead of the verdict:

```xml
<content>
<explanation>...</explanation>
<is_correct>true</is_correct>
</content>
```

*Grading standard.* Substance counts and wording does not. A Generated Answer passes if it contains the key points of the Correct Answer, omits nothing critical and contradicts nothing. Extra detail is accepted as long as it agrees with the reference.

*Two verdicts from the recorded run.* Both reflect the Claude documentation of that time.

1. One question concerned embeddings. The key points were that Voyage AI was Anthropic's recommended embeddings provider, that it offered customized, domain-specific models (finance and healthcare were the examples), and that it supplied bespoke fine-tuned models for individual customers. The Generated Answer said more about Voyage AI's model offerings than the reference did, and Claude 3.5 Sonnet marked it `true`.
2. Another question concerned creating multiple test cases for a prompt. The steps were to click the 'Add Test Case' button, fill in values for the prompt's variables, and repeat for each further case. The Generated Answer added that the evaluation suite can be re-run, which the judge treated as harmless elaboration and also marked `true`.